Anthropic's blog post on best practices for prompt engineering covers the general craft of writing prompts, going beyond techniques that are specific to Claude. It is published at https://claude.com/blog/best-practices-for-prompt-engineering. The post is a separate resource from the "Prompting best practices" page in the Claude documentation, which is the reference for Claude's prompting techniques.